**Q: My understanding is that when you extend a scANVI reference with scArches, the training call updates just the parts of the model that belong to the new data. Is that how the bio-research plugin's example does it?**

Yes. In the scArches example from the scvi-tools skill's label transfer reference (bio-research plugin, Anthropic's knowledge-work-plugins repository), only the query-specific parameters are trained. scArches is the option that extends an existing reference model with query data instead of retraining it from scratch. Once the reference layers are frozen and `scanvi_query` has been created with `load_query_data`, training runs for at most 200 epochs with weight decay set to zero:

```python
scanvi_query = scvi.model.SCANVI.load_query_data(adata_query, scanvi_ref)

# Train only query-specific parameters
scanvi_query.train(
    max_epochs=200,
    plan_kwargs={"weight_decay": 0.0}
)
```